Marisol, a product manager, has just been given an interactive page for trying out options on a dashboard screen. She has moved several settings and likes what she sees, but she is unsure how her choices get back to Claude so the work can continue.

The page was made by the Playground plugin from Anthropic's `claude-plugins-official` repository, and it is a playground: a self-contained HTML file with controls, a live preview and a prompt output. Its workflow has three steps. First the user adjusts the controls. Next the user explores visually, comparing results in the preview. Finally the user copies the generated prompt back into Claude. Marisol has done the first two steps, so what remains is to press the copy button beside the prompt at the bottom and paste that text into Claude.